Screenshots or product photos can be handed to Claude for work in its server-side sandbox, and the file format is the thing to check before uploading. A PNG screenshot qualifies, as does a JPEG photo, a GIF or a WebP file. Those four are the image formats that the Claude API's code execution tool supports for upload.